A developer inherits a real estate listings backend whose allowlist has five single-address entries starting with `34.162`, each commented "Anthropic." Nobody remembers adding them, and he isn't sure whether deleting them would stop Claude from reaching the listings server.

They should be removed. These are phased-out outbound addresses, which Anthropic no longer uses to send requests to your systems:

```text
34.162.46.92/32
34.162.102.82/32
34.162.136.91/32
34.162.142.92/32
34.162.183.95/32
```

Anyone who allowlisted them should take them out of firewall rules and IP allowlists. If the backend still restricts connections from Anthropic services, such as MCP connectors, the current outbound IPv4 ranges to allow as incoming traffic are `160.79.104.0/21` and `153.61.208.0/20`.